The getting-started phase in Anthropic's Claude Cowork deployment guide has a modest goal. It aims to move a handful of people from Level 0, where they ask Claude questions, to Level 1, where they hand Claude a real folder of work and get a finished deliverable back. Teams are not building skills or plugins at this point. Their job is to find the two or three workflows where a Level 1 win is obvious enough that the people who experience it will want to encode it.